Every few days, someone at a marina management software company emails screenshots of Claude's Security posture page to the security team, so that the team can see who signed off which control. The team would rather have those changes in its security information and event management (SIEM) system.

Claude's Compliance API covers this. A sign-off on that page is an attestation: the value that an organization records for a security control. The Activity Feed logs changes to attestations as activities of the type `org_security_control_attestation_updated`, and those activities can be ingested into a SIEM. One is written when a person records, changes, saves again or clears an attestation, or when an attestation ends automatically.

The feed has gaps, however. It does not record every change, so a quiet period in the SIEM does not prove that nothing changed.